Some companies should put Enterprise Frontier Safeguards (EFS) in a new Claude Platform organization and avoid declaring their current one free of protected health information (PHI), whether the declaration would go through the Verification Portal or through their account team. The rule covers a company that meets two conditions together: it has a Business Associate Agreement (BAA) with Anthropic, and it has Legacy Zero Data Retention (ZDR).